Projects in Claude Cowork are dedicated workspaces for organizing tasks, and each one has its own files, links, instructions, and memory. All Cowork users can use them. Projects have no separate admin controls, so owners of Team and Enterprise organizations cannot restrict project creation at the organization level at this time.